An IT administrator named Tomás supports engineers who clone new repositories every week. He wants to know whether a shared tool server can already count as approved in a folder that an engineer has just downloaded and hasn't yet marked as trusted.

In Claude Code, it can, depending on where the approval is stored. MCP (Model Context Protocol) servers listed in a project's `.mcp.json` need approval, and three sources of approval still apply in an untrusted folder:

* the user's own `~/.claude/settings.json`
* managed settings
* settings passed with `--settings`

An approval committed to the project's `.claude/settings.json`, such as `enabledMcpjsonServers`, is ignored by `claude mcp list` and `claude mcp get` until someone runs `claude` there and accepts the workspace trust dialog. Rejections aren't limited this way: a `disabledMcpjsonServers` entry in any settings file still rejects the server.